**Q: Does an MCP server generate a fresh subscription ID for a listen stream? I'm trying to work out which subscription a closing response belongs to.**

A: No new ID is generated. In Model Context Protocol (MCP) version 2026-07-28, the `_meta` key `io.modelcontextprotocol/subscriptionId` in a `SubscriptionsListenResult` holds the JSON-RPC ID of the `subscriptions/listen` request that opened the stream, which also equals the closing response's `id`. If your request used `"id": "listen-1"`, the graceful close looks like this:

```json
{
  "jsonrpc": "2.0",
  "id": "listen-1",
  "result": {
    "resultType": "complete",
    "_meta": {
      "io.modelcontextprotocol/subscriptionId": "listen-1"
    }
  }
}
```

The key identifies the stream being closed so that the client can correlate it with the originating subscription. It mirrors the same key on the stream's notifications, so one identifier covers both.